**If I poll a Managed Agents session before archiving and the retries run out, do I archive anyway?**

No. Make the archive conditional on the last status you saw. The reference TypeScript pattern for Claude Managed Agents tries up to 10 times, pauses 200 ms between tries, and exits early once the status leaves `running`:

```ts
let s
for (let i = 0; i < 10; i++) {
  s = await client.beta.sessions.retrieve(session.id)
  if (s.status !== 'running') break
  await new Promise(r => setTimeout(r, 200))
}
if (s?.status !== 'running') {
  await client.beta.sessions.archive(session.id)
}
```

A session that still reports `running` after those roughly 2 seconds skips the archive; let it settle or escalate it. The polling is there because the stream's `session.status_idle` event runs slightly ahead of the queryable status. It doesn't cover open workflow runs, which can still cause a 400 on an `idle` session.